**Q: I'm writing a router that picks a Claude model per request. For which ones can it send the "disabled" thinking setting?**

Support for `thinking: {type: "disabled"}` depends on the model, so the router needs a per-model rule:

- Opus 4.8 and Opus 4.7 accept it.
- Fable 5, 5.1 and 5.2 return a 400. Leave the `thinking` parameter out of the request entirely.
- Claude Opus 5.6, Claude Sonnet 5.6 and Claude Opus 5.5 return a 400. Omit `thinking` and control depth with `output_config.effort`.
- Claude Sonnet 5.5 returns a 400. It turns thinking off with `thinking: {type: "between_tools"}`, which requires effort `high` or below, no other `thinking` field and no per-message effort change.

A 400 from the Claude API is not retryable, so the router has to build the right body before sending.